Three independent tries at a single well-posed statement are judged more valuable late in a run than one try apiece at three different statements. On that reasoning, the judge has three workers receive the very same file: the round's q1, duplicated with `cp` into q2 and q3 without changing a byte. Each begins with the line 'kind: attempt' and names the missing statement, the unproved step toward the goal, as its open question. This duplication is prescribed by the Closing rule of `/math-proof:siege` in the math-proof plugin.